Employees at a publishing house started forwarding screenshots of a warning inside Claude Desktop in late November 2026. Their administrator, Lucía, had long used separate switches to control the Chat and Cowork tabs, and she could not find those switches in the latest policy templates.

Claude Desktop v4.16336.0 (2026-11-03) deprecated `coworkTabEnabled`, `chatTabEnabled` and `chatAdvancedFileAnalysisEnabled`, and removed them from the policy templates. The replacement is `desktopHome`. Users see an in-app warning from November 17, 2026 while one of the three keys is still set, which explains the screenshots.

That release and later ones ignore the three keys from 12:00 PM PT on December 17, 2026, while earlier releases go on reading them. Lucía needs to move her configuration to `desktopHome`.